`CLAUDE_CODE_ENABLE_TELEMETRY=1` is the environment variable that turns on OpenTelemetry export in Claude Code. Two more variables pick the exporters, and both are optional, so configure only the ones you need. `OTEL_METRICS_EXPORTER` takes `otlp`, `prometheus`, `console`, or `none`. `OTEL_LOGS_EXPORTER` takes `otlp`, `console`, or `none`.

```bash
export CLAUDE_CODE_ENABLE_TELEMETRY=1
export OTEL_METRICS_EXPORTER=otlp
export OTEL_LOGS_EXPORTER=otlp
claude
```